**My app rewrites a small status line in the top-level `system` field on every request. The rest of the prompt never changes, so most of the cache should survive, shouldn't it?**

It won't. Prompt caching hashes the prefix in the order `tools`, `system`, `messages`, which puts the top-level `system` field close to the very start. An edit of any size, down to one sentence added at the end, yields a different hash. The request then misses the cache for the system prompt and for every cached message that follows it.

On models that support mid-conversation system messages, such as `claude-opus-5-6`, leave `system` alone and append a `{"role": "system"}` message with the status line to `messages`. The cached prefix then stays intact.